Henrik runs billing for a service that hosts remote coding workspaces with Claude Code preinstalled. His first plan is one company key behind the scenes, with each customer's share of model usage added to their invoice.

Anthropic's conditions for hosting Claude Code rule this out, unless the two companies have mutually agreed otherwise. Every end user has to authenticate with a credential of their own. Three kinds qualify: an Anthropic API key, Claude subscription plan credentials, or a credential from a third-party inference provider, meaning Amazon Bedrock, Google Cloud's Agent Platform, or Microsoft Foundry.

The bill follows the credential. Usage is charged straight to the end user under that person's own agreement with Anthropic or, for a third-party provider, with that provider. A customer who brings a Microsoft Foundry credential is billed under that provider's agreement, and Claude usage never appears on Henrik's invoices.